**Q: Creating my Bedrock Managed Agents session with the file `Q3 report.xlsx` returns a 400. I figured it was a temporary glitch and added retries. Should I just back off longer?**

Retrying won't help, because the name is the problem. For an `s3_object` resource in Claude Managed Agents on Amazon Bedrock (beta), each folder name in `s3_uri` must begin with an ASCII letter or digit and hold only ASCII letters, digits, `.`, `_` and `-`. An object name that follows the same rule is accepted; other names, like yours, can fail with a 400 error. Copy the object to a name such as `Q3-report.xlsx` and send that name.

The URI takes the form `s3://bucket/name` or `s3://bucket/folder/name` with no trailing `/`. It allows up to 1024 bytes in total, with any `{session_id}` filled in, and 255 bytes per name after the bucket.